A teacher who codes on weekends wants one Python method that fetches anything his lesson server offers, whether a class list in JSON or a worksheet in plain text, and returns it ready to use.

His server speaks the Model Context Protocol (MCP), so these items are resources: information exposed for direct inclusion in prompts. This pattern for a Python MCP client covers both kinds:

```python
import json
from pydantic import AnyUrl

async def read_resource(self, uri: str) -> Any:
    result = await self.session().read_resource(AnyUrl(uri))
    resource = result.contents[0]

    if isinstance(resource, types.TextResourceContents):
        if resource.mimeType == "application/json":
            return json.loads(resource.text)

    return resource.text
```

The method requests the resource by URI and takes the first item of `contents`. JSON text comes back as a parsed object, and other content comes back as raw text.